A school district is opening two campuses and closing one, and Elena, its telecom administrator, wants software to create, edit and retire the automated answering lines for each site. In Zoom Phone these are auto receptionists, and the Zoom plugin for Claude (anthropics/knowledge-work-plugins) lists the OAuth scope for each endpoint in its granular scopes reference.

Getting one auto receptionist uses `phone:read:auto_receptionist`, and listing them uses `phone:read:list_auto_receptionists`. Adding one uses `phone:write:auto_receptionist`, and updating one uses `phone:update:auto_receptionist`. The delete endpoint is named "Delete a non-primary auto receptionist" and uses `phone:delete:auto_receptionist`.

None of these five scopes is listed without a suffix. Each ends in `:admin` or `:master`, so the full string Elena records for a new campus is `phone:write:auto_receptionist:admin` or `phone:write:auto_receptionist:master`.